A community radio station's playlist agent keeps current notes in `/notes/` and old copies in `/notes_backup/`. The weekly digest should cover the current folder and leave out its similarly named neighbor.

Both folders are paths in a Claude Managed Agents memory store, a set of text files that persists across agent sessions (public beta, `agent-memory-2026-07-22` header, sent automatically by the SDK). The `path_prefix` parameter of `memories.list` scopes a listing, and it should end with a trailing slash: `"/notes/"` matches `/notes/a.md` but not `/notes_backup/old.md`. In Python:

```python
for m in client.beta.memory_stores.memories.list(store.id, path_prefix="/notes/"):
    print(m.path)
```

How far the listing descends is a separate control. The `depth` parameter bounds the tree walk, while `path_prefix` decides which part of the tree is covered. The results are metadata only unless the call also passes `view="full"`.